# Troubleshooting: A Claude Code Settings Edit Has No Effect on the Running Session

**Expected behavior.** Claude Code watches user, project, local, and managed settings files and reloads them when they change. Most edits, including those to `permissions`, `hooks`, and credential helpers such as `apiKeyHelper`, take hold without a restart. If yours didn't, run `/status` inside Claude Code to see whether the file loaded, then work through these causes.

**The file has a syntax error.** Settings files are strict JSON. A trailing comma or a `//` comment breaks the file, and the next start of Claude Code reports it as a Settings Error.

**The key is read only at session start.** Editing `model`, `effortLevel`, or `modelSettings` doesn't alter a session in progress. Run `/model` to switch models and `/effort` to change effort. Certain admin-side keys, such as `requiredMinimumVersion`, also wait for a restart.

**The file is new.** A settings file created mid-session loads if its folder already existed when the session began. The project's `.claude/` folder is more forgiving: Claude Code loads the file even when you create that folder during the same session.

**You removed `permissions.blockReadsOutsideWorkingDirectories`.** The file tools keep enforcing the block in the running session after the key is deleted. Remove the key from every settings file that sets it, then restart each running session.

**The value comes from your organization.** Managed settings delivered through MDM or the claude.ai console arrive in a running session on a schedule, not at the moment someone saves them.